Ten tokens are not enough to answer "Explain quantum physics", so a Claude Messages API call to `claude-opus-5-6` with that cap returns a partial reply. Your Python SDK code can recognize the situation from the stop reason and then consider sending a further request that continues the answer:

```python
if response.stop_reason == "max_tokens":
    # Truncated: consider another request to continue
    print("The answer is incomplete")
```

Here `response` is the return value of `client.messages.create`, and the cap responsible is the request's `max_tokens` parameter. Resumable Messages (beta), if enabled, has separate handling for this stop.